The DPoP (Demonstrating Proof of Possession) requirement on an Okta application might have to be switched off to reproduce Anthropic's example of federating an Okta service app to the Claude API with Workload Identity Federation. That example shows just one of the ways to configure Okta and authenticate to it. For production, the configuration and authentication mechanisms should follow the company's own guidance, security requirements and practices.